**Deciding tool permissions with your own Python code**

A Python Agent SDK application that needs its own rules for which tool calls Claude may make writes them as an async function and hands that function to `ClaudeAgentOptions` under the name `can_use_tool`. One mistake defeats the setup: listing the same tool in `allowed_tools`. That list auto-approves tools, and its approval comes earlier than the callback. To gate `Write` and `Edit` in code, leave them off the list.

```python
# Write and Edit are deliberately not in allowed_tools
options = ClaudeAgentOptions(can_use_tool=custom_permission_handler)
client = ClaudeSDKClient(options=options)
```